A developer keeps her clone of moremas/build-with-claude in an unusual projects folder and has linked the onboarding skill into her Claude skills directory with a symlink. She worries that the installer will search for the apps beside the link and come up empty.

The m5-onboard skill (cwc-makers plugin) handles this layout. When `install_apps.py` resolves its `--src buddy` shorthand to the app bundle inside the repo, it takes `os.path.realpath(__file__)` and walks up from the script to reach the `buddy/device/` directory.

This lookup works for any clone location, including symlinked skill installs at `~/.claude/skills/m5-onboard/`. She doesn't need to move her clone or configure a path. The repo lookup is second in the resolution order, so it applies as long as the `M5_BUDDY_DIR` override, which always wins, isn't set.